Before any recommended community skill is installed during legal-builder-hub onboarding, the user sees a summary of its SKILL.md and chooses which ones to take. The recommendations come from matching the user's profile against registry skills. That profile is gathered earlier, through Part 0 (a check of role and integrations) followed by the five questions on practice type, industry, team and tooling comfort. These are the steps that the `/cold-start-interview` workflow in anthropics/claude-for-legal tells Claude to follow.